Beta is the status of the Safety Cases API everywhere it is offered. This part of Anthropic's Compliance API lists, reads and responds to Safety Cases over HTTP. Its support covers the Messages API on all models. Three platforms offer it: the Claude API, Claude Platform on AWS, and Claude Models on Google Cloud (Anthropic managed). The status doesn't vary by model or among those three platforms.